**Where the app store age check for Claude applies**

*Question:* I follow app regulation fairly closely, and my understanding was that app store age verification switched on across the whole US at once. Does the age check behind the Claude mobile app work that way?

*Answer:* No, it isn't a single nationwide launch. The laws that require app stores to verify ages and share them with developers exist in certain US states, and the requirement is being rolled out in stages across different states. Claude uses that app store information to enforce its minimum age. The minimum itself doesn't depend on the rollout: Anthropic requires all users to be at least 18 to create and use a Claude account.